A freight tracking service has a habit of rejecting bad requests with a home-made body such as `{"problem": "denied"}`. Its developer is adding support for customers' agents at the OAuth token endpoint and is about to reuse that format for rejected sign-ins.

When the request is a workload authorization grant from Claude Managed Agents, a failed check should produce a standard OAuth error instead, such as `invalid_grant` or `invalid_scope`. The grant is a short-lived JWT that Anthropic sends to identify an agent and its organization; the feature is in beta and available by request. The server checks issuer, signature, type, audience, time, resource, its own account identifier if used, caller, scope and replay. A token is returned only when every check passes, so the developer routes any failure to a standard OAuth error response.